Risk tolerance called for a legal partner, trust boundaries and security-sensitive code called for domain experts, and product sense and taste called for product managers and designers. Those were the places where the Claude Code team still wanted human reviewers, by Fiona Fung's account at Code w/ Claude SF 2026. Claude took the style checks and linting, the PR (pull request) feedback requests, bug catching and fixing ahead of a full commit, and added tests. The team relied heavily on Code Review, and Fung summed up the division as "trust but verify."